A corporate archivist never plants odd sentences in her files. Every answer she needs is a line that belongs where it is, so she doubts that a trick devised for inserted sentences would do anything for her.

Anthropic's December 6, 2023 article "Long context prompting for Claude 2.1" speaks to her case. Its revised prompt started Claude 2.1's response with "Here is the most relevant sentence in the context:", and Anthropic reported that this also improved performance on single-sentence answers that were not out of place. The demonstration was the Yahoo/Viaweb example, which asked what the author did a few hours before the Yahoo acquisition was announced, a question answered by an original line in Paul Graham's Viaweb essay. With the revised prompt, Claude 2.1 achieved 90-95% accuracy on that example.